**Q: We sell on Shopify and the payments settle through Stripe. To get total revenue, can't Claude simply add the two together?**

No, because that would count the same sales twice. The report-builder skill in Anthropic's small-business plugin flags this as a double-count risk: a Shopify order settled through Stripe appears in both systems. The skill gives Claude three instructions. It should pick one system as the revenue source for each report, state that choice in the report's summary, and use the other system only for fees and timing. For example, a report that takes revenue from Shopify would say so in its summary and would draw on Stripe only for fee and timing information.